# Troubleshooting: Claude shows no skills from my MCP server

**Symptom.** Your MCP server serves skills through the MCP Skills extension, but Claude Code or a Claude chat doesn't load them.

**Check how a TypeScript server starts.** The MCP TypeScript SDK (`@modelcontextprotocol/server` 2.5.0) can declare the extension, compute digests and answer `skills/list`, `skills/get` and `resources/read` for you. If the code calls `server.connect()` with a stdio or Streamable HTTP transport, however, the server refuses `server/discover` and Claude lists no skills. Switch to `createMcpHandler` or `serveStdio`.

**Check the skill names.** `anthropic-skills` is a reserved name, and Claude can hide every skill from a server when one skill uses it. Each `frontmatter.name` in `skills/list` must also match the last folder in the entry's `uri` and consist of 1 to 64 lowercase letters, digits and single inner hyphens.

**Check the Claude Code version and setup.** Skills load only in supported setups. Servers other than claude.ai connectors need v2.1.331 or later. Connectors added on claude.ai need v2.1.347 or later, so a version between the two loads skills from the first kind only.

**Check the chat.** A **Chat** or **Cowork** choice in the message box means that the account doesn't have the unified Claude experience, which combines chat and Cowork, and chats outside it load no skills. Look at the model picker next: a chat needs a supported model, and most chats set to **Auto** don't load skills. Chats in an organization with a compliance setting such as HIPAA don't load them either.